**I keep hearing Claude Duet compared to executive support staff. Why did Anthropic build it?**

Anthropic's stated reason is that much of the workday goes into keeping track of what's happening, updating documents, and communicating across different apps. The company observed that senior executives often have staff to help with this kind of work, while most people handle it themselves. Anthropic said it built Claude Duet, its proactive agent for work, to be a partner in those tasks so that more people can make room for the decisions and projects that matter most.